An engineering manager has to estimate how long her team would need to wrap Zoom's staffing and scheduling calls in a client library. She wants to know how many calls exist and how they are grouped.

According to the Workforce Management reference in the Zoom plugin, from Anthropic's knowledge-work-plugins repository, the Zoom Workforce Management API has 12 endpoint operations across 9 path templates and 5 tags. An operation is one HTTP method on one path, and a tag is a named group of operations. Organizational Groups is the largest tag, with 5 operations. Forecasts, Imports and Reports have 2 each, and Schedules has 1.

Operations outnumber path templates because some paths accept several methods. For example, `/workforce-management/organizational-groups/{organizationalGroupId}` takes GET, PATCH and DELETE, so one template accounts for three operations in her estimate.